**Beta headers on the Claude API**

Some Claude API capabilities are released as betas before they join the standard API. A beta header is how a request opts in to one of these experimental features or new model capabilities. The opt-in is a name, and each feature's documentation gives the exact string to send. That name travels either in the `anthropic-beta` HTTP header or in the `betas` parameter of a client SDK.

In raw HTTP, the header sits beside the usual ones:

```http
POST /v1/messages
Authorization: Bearer YOUR_API_KEY
anthropic-version: 2026-10-21
anthropic-beta: BETA_FEATURE_NAME
content-type: application/json
```

`BETA_FEATURE_NAME` is a placeholder for the real beta name, and `YOUR_API_KEY` stands for the caller's key.

SDK users reach the same features through a dedicated beta namespace, a part of the client meant for calls with beta features enabled. It is spelled `client.beta` in general, `client.Beta` in C# and Go, `client.beta()` in Java and Rust, and `$client->beta` in PHP.

Opting in has consequences, because beta features are experimental. A beta may receive breaking changes, which come with notice. It may be deprecated or removed altogether. Its rate limits or its pricing may differ, and it may be unavailable in some regions.